A thumbs up or thumbs down tells an agent nothing about why its output was good or bad. For that reason, a few detailed, domain-specific comments from a senior engineer can outweigh a large pile of cursory reactions. Quantity still counts, and Zach Lloyd says a bigger corpus of quality signal is better. This ranking of quality over volume is one of the tips that Lloyd's company, Warp, gives for building agents that improve from human feedback.